A researcher running several Claude Code sessions finds that routine "heartbeat" notes from the others clutter what Claude reads. He wants his mod to filter them on the way in.

The `session.receive` event fires when a message arrives for the session, before Claude reads it. The hook gets `e.text` and `e.origin.kind`, with values such as `peer` or `peer-send-message` for another session or agent, `task-notification`, or `scheduled-trigger`. Returning `next(e)` passes the message through unchanged, and returning `{ consumed: reason }` keeps it from Claude:

```javascript
on('session.receive', async ($, e, next) => {
  if (e.text === 'heartbeat') return { consumed: 'routine heartbeat' }
  return next(e)
})
```

He first considered filtering on who sent the note. That is unreliable: the sender's name on a received message is whatever the sender wrote, so a mod shouldn't base a decision on it.